Your `deny` and `ask` rules and your `PreToolUse` hooks in Claude Code don't always have the last word on a tool call. Many of the calls they would stop can be approved by a mod, which is a plugin that runs event handlers inside Claude Code with your permissions. What blocks this is Claude Code's built-in guard: in a session where it's loaded, the default is that a user's mod cannot approve those calls.